# Lecture notes: what `null` means in a remote session transcript

A response from the Compliance API endpoint `GET /v1/compliance/apps/sessions/remote/{session_id}/messages` (Claude Enterprise only) has three top-level keys: `session` for metadata, `data` for the messages, and `next_page`. The value `null` occurs under all three and means something different each time.

**In `next_page`, it means the end.** The last page of the transcript carries `"next_page": null`.

**In `session`, it can mean "ask the list endpoint."** The envelope reports `user.email_address`, `started_by_user` and `claude_project_id` as `null` on every call, whatever the true values are. A `null` project ID here says nothing about whether the session is in a project. The remote session list endpoint supplies these three values. The field `scheduled_task_id` is not blanked this way and agrees with the list.

**In a message, it means no attributed sender.** Consider this entry of `data`:

```json
{
  "id": "csev_01HjKmNpQrStUvWxYzAbCdE2",
  "role": "user",
  "created_at": "2026-07-01T17:04:05Z",
  "content": [{"type": "text", "text": "...", "truncated": false}],
  "sent_by_user_id": null,
  "content_unavailable": false
}
```

The `sent_by_user_id` field is filled only when the session is agent-owned, the message has the `user` role, and the sender is attributable. Every assistant message has `null`, and so does any user message outside those conditions.

The `role` field does not settle authorship either, since some `user` messages do not come from a person. The transcript is also narrower than what Claude saw: it does not include every message that Claude received. Its `content` arrays hold `text`, `tool_use` and `tool_result` blocks for prompts, responses, tool calls and tool results, and thinking blocks and images are left out.